Before each firmware release, engineers at an e-bike maker follow a written procedure and run a shell script of checks. They already uploaded the pair to their workspace as a custom skill and now want it versioned in GitHub, but they expect to rewrite it first.

No rewrite is needed. In Claude Managed Agents (beta), a skill stored in a repository uses the same `SKILL.md` format as an uploaded custom skill, and its directory can ship scripts and resources:

```text
.claude/skills/release-process/SKILL.md
.claude/skills/release-process/scripts/run_checks.sh
```

When a session in a cloud sandbox mounts the repository as a `github_repository` resource, the skill is discovered at session start. Once a task matches, the agent reads `SKILL.md`, including the scripts and resources bundled with it. The platform loads repository skills without review, so the engineers should mount only a repository they trust.